**Worked example: matching a study plan to Rally MCP tool names**

Consider a researcher who has connected Rally's MCP server, which the Claude marketplace lists as the plugin rally-mcp. The server links Rally to an agentic recruitment workflow and is meant for research teams that want to speed up study planning, recruiting and synthesis while staying in their AI environment. The researcher's plan has four parts, and tools (the named operations that the plugin offers the assistant) are matched to each part below by name.

**Planning.** New studies can be drafted through conversation. The names that relate to this part are `build_study`, `build_screener` and `build_survey`, with `get_consent_forms` for consent forms.

**Finding people.** The researcher can search the participant pool in natural language. Listed recruiting tools include `check_recruiting_feasibility`, `build_recruiting`, `create_population` and `add_people_to_study`. Two others mention an external panel: `build_external_panel_audience` and `decide_external_panel_applicants`.

**Running the study.** Rally's server lets the researcher manage studies and interview sessions. Among the participant tools, `append_note_to_participant` refers to notes on a participant and `cancel_incentive` refers to incentives.

**Wrapping up.** For synthesis, the researcher can access recorded transcripts and survey responses through the server. The study-management group also contains `close_study`.

The order above is this researcher's own arrangement for the example, and the matches rest on the tool names as the plugin lists them.